Share chats externally is the admin setting that decides whether a chat on a Claude Team or Enterprise plan can leave the organization. Unless an admin turns it on, sharing stays inside: members can invite other members of the organization and nobody else. A coworker who isn't a member of the organization yet counts as outside it, so inviting them also requires this setting. Public links, which let anyone with the link view a chat, aren't available on these plans.